A finding that rests on judgement, with no measured characteristic behind it, gives a statistical process control (SPC) check nothing to compute. The instructed response is to leave the check out and give the reason, never to fill the gap with an impression. A nonconformance report (NCR) that lacks its cited requirement is treated more strictly: work is blocked, with a pointer back to `ncr-writeup`. Both responses are defined for Claude in `root-cause-capa`, one of the skills in the Claude for Manufacturing plugin.